**Rate limit of Update Plugin**

Update Plugin (`POST /v1/organizations/plugins/{plugin_id}`), the Claude Enterprise Plugins API endpoint that sets and pins a Plugin's served version, is limited to 60 requests per minute per organization. The allowance is not reserved for this endpoint. Every Plugins API request that creates, changes or deletes something draws on the same 60 per minute.